**Q: What do I have to fill in for a prompt hook in Claude Code? Can I pick which model runs it?**

Prompt hooks and agent hooks are the Claude Code hook types that send text to a model rather than running a shell command. On top of the fields common to all hooks, they accept two of their own:

- `prompt` (required): the prompt text that gets sent to the model.
- `model` (optional): the model that performs the evaluation.

So yes, you can choose the model by setting `model`. When you leave it out, the hook falls back to the model Claude Code uses for background functionality. Both fields work the same way for prompt hooks and agent hooks.